**Q: I learned that extended reasoning in Claude means handing it a token allowance. Is that still how it works from Java, or is my knowledge stale?**

It's accurate for older models only. The fixed allowance, called a thinking budget, is written `ThinkingConfigEnabled.builder().budgetTokens(N)` in the Java SDK, and Claude API support for it falls into three tiers:

1. **Models older than 4.6:** the budget is how you enable thinking. It must be at least 1024 and below `maxTokens`.
2. **Opus 4.6 and Sonnet 4.6:** the budget is deprecated.
3. **Fable / Mythos 5/5.1/5.2, Opus 4.7+ and Sonnet 5+:** the budget is removed, and a request that sends it gets a 400.

For the second and third tiers, use adaptive thinking, where Claude chooses when and how much to think:

```java
.thinking(ThinkingConfigAdaptive.builder().build())
```